**Q: We're two co-founders setting up Claude Enterprise. Can we both be Primary Owner? And I assume that seat is free since it's just administrative?**

No on both counts. A Claude Team or Enterprise organization can have only one Primary Owner, so the two of you cannot share the role. The Primary Owner seat also uses one of your plan's licenses, so include it when you count seats.

If you'd rather not pick between yourselves, there is another option: the Primary Owner can be a service account that isn't tied to an individual user. The organization still has exactly one Primary Owner in that arrangement, and that seat still takes up a license.